**Q: How many tools ship with the SpotDraft plugin for Claude, and how do they break down?**

The SpotDraft listing in the Claude marketplace names 24 tools. Twenty of them have names beginning with `get_`, such as `get_contract_details`, `get_counter_parties`, `get_templates`, `get_legal_intakes` and `get_analytics_catalog`. The remaining four start with a different verb:

- `add_contract_comment`
- `create_contract_approvals`
- `create_legal_intake`
- `delete_legal_intake`

By prefix, the count is 20 `get_` tools, two `create_` tools, one `add_` tool and one `delete_` tool. Two of the four tools outside the `get_` group are named for contracts (comments and approvals), and the other two are named for legal intake.